**Q: There's a `system.message` event partway through my Managed Agents session on Amazon Bedrock. What is it, and can it contain images like a user message can?**

A `system.message` event is a system message that comes in the middle of a conversation. Its content gets appended to the session as a turn with `role: "system"`. Images aren't possible: `content` is text-only, made of blocks with `type: "text"` and a `text` string of at least 1 character.

The `processed_at` field records when the system message was processed and is omitted while the event is queued. A queued event returned by the beta endpoint `GET /anthropic/v1/sessions/{session_id}/events` therefore looks like this:

```json
{
  "type": "system.message",
  "id": "sevt_01ABCDEFGHJKLMNPQRSTUVWX",
  "content": [{"type": "text", "text": "Keep answers short from now on."}],
  "sent_by": null
}
```